MCP prompts work like pre-built workflows. In the Model Context Protocol, a prompt is a reusable set of user and assistant messages, and it combines the MCP server's tools and resources to accomplish a specific task. The "format" prompt in the Claude Academy course's example server is one such workflow, and its task is rewriting a document in Markdown.